A prompt cache restart on the Claude API can be triggered by configuration changes between calls. Changing the model, changing the tool definitions, or changing a request setting can each cause one. A restart matters for latency because cache reads are what let a call skip reprocessing the prefix and reach its first token sooner. An application that cares about response time should therefore choose its model, tools and settings up front and hold them steady for the length of a conversation.